# From configuration to container: the order of events in Managed Agents

Running an agent in a cloud sandbox with Claude Managed Agents involves one step that happens once and several that concern each session. The feature is in beta, under the header `managed-agents-2026-04-01`, on the Claude API, Claude Platform on AWS and Claude Models on Google Cloud (Anthropic managed).

**Once: define the environment.** An environment is the sandbox configuration. In the Python SDK, `config` carries the type and may also carry `packages` and `networking`. A unique, descriptive `name` lets you tell environments apart.

```python
environment = client.beta.environments.create(
    name="report-builder",
    config={
        "type": "cloud",
        "packages": {"pip": ["pandas"], "apt": ["graphviz"]},
        "networking": {"type": "limited", "allow_package_managers": True},
    },
)
```

To run sandboxes on your own infrastructure, use self-hosted sandboxes in place of `type: cloud`.

**Each time: start a session.** The environment's ID goes in as a string, next to the ID of an existing agent:

```python
session = client.beta.sessions.create(
    agent=agent.id,
    environment_id=environment.id,
)
```

Multiple sessions can point at `report-builder`. Each one gets a fresh Linux container, isolated from the others.

**Before the agent uses the sandbox: packages install.** Package managers run alphabetically: `apt`, `cargo`, `gem`, `go`, `npm`, `pip`. In the example, apt-get installs `graphviz` before pip installs `pandas`, although `pip` is written first.

**Afterward: the transcript remains.** Sessions are stateful resources, and their transcripts persist until you delete them. Managed Agents is not eligible for ZDR (zero data retention), except for self-hosted Managed Agents under Legacy ZDR.